Oluwaseun, who writes training-room software for a logistics firm, wants a large speaker view with a row of smaller faces underneath, and he wants the arrangement recomputed whenever Zoom reports the space available.

In Custom UI mode of the Zoom Meeting SDK for Windows, the app controls all layout. When the video container, the rendering surface, receives `onLayoutNotification(RECT wnd_client_rect)`, the app should recalculate every video element's position and re-apply it with `SetPos`. This example comes from the partner-built Zoom plugin in anthropics/knowledge-work-plugins:

```cpp
void OnLayoutNotification(RECT clientRect) {
    int width = clientRect.right - clientRect.left;
    int height = clientRect.bottom - clientRect.top;

    // Active speaker: top 70%
    RECT activeRect = { 0, 0, width, (int)(height * 0.7) };
    pActiveElement->SetPos(activeRect);

    // Gallery: bottom 30%, evenly split horizontally
    int galleryTop = (int)(height * 0.7);
    int elemWidth = width / galleryCount;
    for (int i = 0; i < galleryCount; i++) {
        RECT r = { i * elemWidth, galleryTop, (i+1) * elemWidth, height };
        normalElements[i]->SetPos(r);
    }
}
```

The active speaker gets the top 70%, and the gallery elements share the bottom 30% in equal widths, side by side.